"Which of my listings fit Easter?" is the kind of question an Etsy seller might bring to the Seasonal Planner for Etsy plugin for Claude, and the same goes for Christmas, Valentine's Day, Mother's Day or Father's Day. One skill covers such requests by planning seasonal tags for a single holiday, with before and after tags, and applying them to the listings. Its name is season-tag-plan.